To learn what a Claude API task costs before optimizing, existing history is the first choice because it costs nothing. Without it, a paid run can produce the figure once the user approves. Should the spend be declined, the code and any Console bill figure support an approximation that must be labeled an estimate. This ordering aims at the cheapest honest number, which `/claude-api cost-optimize` records as the baseline cost per task.